**Q: Which kinds of network rule does agentpolicy hand to a human instead of deciding itself?**

In the `openshell-policy` quickstart in anthropics/claude-quickstarts, the `agentpolicy` tool uses NVIDIA OpenShell's prover to check rules against a signed ceiling on network access. With OpenShell 0.1.2 it leaves these shapes for a person:

- `enforcement: audit`, no enforcement, or `tls: skip`, which the prover calls `unsupported`.
- `allowed_ips`, even though the prover passes it.
- Rules on query parameters and GraphQL, MCP or JSON-RPC options, which are `unsupported` or not translated.
- A path with a wildcard in the middle, such as `/repos/*/x/**` against a wildcard ceiling. The prover may time out, so agentpolicy tries again first.

`credential_binding` is a different case: it is not checked in this proof and is not used.